**I've used "similar company" tools before and they just matched on industry tags. Is Enrichley's version in Claude the same thing?**

Not according to Enrichley. Its Claude marketplace listing says that the Company Lookalike feature goes beyond broad industry labels and keyword filters. You give it one customer website. Company Lookalike analyzes what that business actually does, then finds similar companies and scores them. So the starting input is a real customer's site, and the matching is based on that analysis of the business. This description is Enrichley's own claim about its product.